Workspaces in the Anthropic API Console are, in Anthropic's words, "unique environments." The September 10, 2024 announcement credits them with three functions. They let developers organize resources, they streamline access controls, and they allow custom spend limits and rate limits to be set on a more granular level. Each of these functions serves developers who manage more than one Claude deployment.